**`/verify` and `/code-review` became manual in Claude Code 2.1.215**

`/verify` and `/code-review` are skills in Claude Code, Anthropic's agentic coding tool. Starting with version 2.1.215, Claude no longer runs either skill on its own. A user who wants one of them invokes it directly by typing its slash command:

```
/verify
/code-review
```

This was the only change listed for the 2.1.215 release.